A developer-relations lead at an analytics vendor has shipped an MCP integration and is debating whether to also write skills to go with it, and where customers would use either. Pendo's experience with its Novus product bears on both questions. Zain Lakhani, Pendo's Chief AI Officer, said over 90% of Pendo customers who use its MCP and skills are using them inside Claude Code. That share covers only the customers who use the MCP and skills, not all Pendo customers. On whether skills are worth writing, he said Pendo found them really important, "because otherwise you're kind of guessing on how to use the MCP effectively."